An atexit handler, meaning a function that runs when the Python process exits, was registered by the Claude Agent SDK for Python starting in version 0.1.74. Its job was to terminate any CLI subprocesses still alive when the parent process exited. The change prevented orphaned `claude` processes from leaking after the application had gone.